**List Tunnel Certificates during the migration window**

List Tunnel Certificates (`GET /v1/organizations/tunnels/{tunnel_id}/certificates`), a deprecated beta endpoint of Anthropic's Admin API, keeps serving existing integrations for now. Those integrations continue to work with the `org:manage_tunnels` scope and this header:

```
anthropic-beta: mcp-tunnels-2026-05-19
```

That support lasts only for the migration window, after which the endpoint is removed. Its replacement is `/v1/tunnels` on the Claude API.